Solar installers use a monitoring agent that pulls panel output from an inverter maker's web API. No MCP server exists for it; the maker simply expects a key on each request. As a stopgap, the developer built a small relay server whose only job is to add that key to the agent's calls.

On Claude Managed Agents (beta), a vault can take over the task of supplying the key. Vaults store credentials that Anthropic manages, and besides MCP credentials they offer a type named `environment_variable`. A credential of this type is substituted into outbound requests at egress, that is, as the request leaves.

To use it, create a vault with `POST /v1/vaults`, add the inverter key as an `environment_variable` credential with `POST /v1/vaults/{vault_id}/credentials`, and pass the vault in the session's `vault_ids`. Raw HTTP calls to these endpoints need the `anthropic-beta: managed-agents-2026-04-01` header.